**Two MCP servers, one tunnel, different audiences. Where does the access rule go?**

On Claude Enterprise we've routed a wiki search server for everyone and an incident tooling server meant for on-call engineers only. Should the limit live in the tunnel?

**Answer:** Put it on the incident tooling server. Claude can call a tunnel route on behalf of any member of your organization, so having a route doesn't narrow who can use what's behind it. Limiting which members use a given MCP server is done by restricting access on that server. Both servers should require OAuth regardless; the incident server additionally admits only your on-call engineers, while the wiki server can accept a wider group.